Memory stores, a beta feature of Claude Managed Agents, are available on Claude Models on Google Cloud (Anthropic managed) with one limit on where the session runs. They aren't supported in self-hosted sandboxes (beta) on this platform. A session that uses a memory store has to run in a cloud environment instead.